**Q: What does srt on Linux do when an `allowRead` entry is itself a symlink?**

Anthropic Sandbox Runtime (srt) binds it back at its own name, from the target it was checked against. The target's own path stays hidden, and its contents are reachable only through the link's name. If a `denyRead` entry or a credential mask overlaps that target, whether at it, inside it or covering it, the deny wins: this carve-out is not restored, and the name is absent inside the sandbox. Three things do not count as an overlap: the denied directory the carve-out is being restored into, anything above that directory, and an entry that denies nothing, such as one naming a path that is not there or a file an `allowRead` entry lifts.